A volunteer at a community radio station hands copies of an audio conversion program to a dozen presenters. Two questions bother her: whether she must write each of them a permission, and whether she has to police what they do afterward.

For software under the GNU General Public License v3.0, such as FFmpeg 7.0.2 as listed in the anthropics/skills repository's THIRD_PARTY_NOTICES.md, section 10 settles both. Its title is "Automatic Licensing of Downstream Recipients." Each time she conveys a covered work, that is, passes on a copy of a work the License governs, the recipient automatically receives a license to run, modify and propagate it, subject to the License. That license comes from the original licensors, so she has nothing to draft. The same paragraph states that she is "not responsible for enforcing compliance by third parties with this License."